Turning a natural language question into data insights and visualizations takes 15+ specialized agents at L'Oréal, and Claude is the main orchestrator directing them. The orchestrator role in this conversational analytics system has three parts: choosing which agents to engage according to what the user asked, coordinating the work of those agents, and synthesizing their results into a clear answer backed by visualizations. The arrangement is described in the Claude Platform customer case study on L'Oréal.